**A teammate has access and you don't**

Two engineers at a robotics lab want to run an agent that summarizes test logs, and they want the agent server on their own machines. One of them can already see the self-hosted option. The other can't, and wonders whether she must file a separate request.

What they want is self-hosted Claude Managed Agents, and there are two ways in. If nobody in your organization has access yet, contact your Anthropic account team, which handles access requests. If you belong to a Claude Console organization that already has access, sign in to the Claude Console at https://platform.claude.com and switch to that organization. The second engineer should therefore check whether she is a member of her colleague's organization and, if she is, switch to it.